**The reuse window in Claude prompt caching**

The reuse window is the time a follow-up request has to hit a Claude prompt cache entry, and it equals the cache lifetime minus the generation time. The lifetime runs from the start of the request that writes or reads the entry, not from the end of its response. With the default 5-minute lifetime, a response that takes 3 minutes to generate leaves 2 minutes. If long responses could push the next request past the lifetime, the 1-hour cache TTL is the option to use.